A trainee on a museum's digital team heard colleagues talk about teaching an AI model to follow their exact way of cataloging objects. She asked what that approach is called and what it actually produces. The answer is fine-tuning. In its July 10, 2024 announcement about Claude 3 Haiku in Amazon Bedrock, Anthropic described fine-tuning as a popular technique to improve model performance. It works by creating a customized version of a model, which is trained to excel at highly tailored workflows. What comes out is a custom model shaped around one organization's particular task. For Claude 3 Haiku, the training material is a set of high-quality prompt-completion pairs, meaning inputs matched with the ideal outputs wanted from Claude. For the museum, those pairs could be object notes matched with finished catalog entries.